**Q: I need to understand how an existing feature works before I touch it. Which feature-dev agent handles that, and what does it look at?**

Use `code-explorer`, one of the three agents in Anthropic's Feature Development Plugin. Its purpose is to analyze existing codebase features in depth by tracing their execution paths. It has five focus areas:

- entry points and call chains
- data flow and transformations
- architecture layers and patterns
- dependencies and integrations
- implementation details

The `/feature-dev` workflow launches it automatically in Phase 2, Codebase Exploration. You can also invoke it manually when exploring code, with a request such as "Launch code-explorer to trace how authentication works".